Thinking titles work on Claude 4 and later models. They are short status lines, in beta on the Claude Messages API, that stream while the model thinks and say what it is working on. The feature is not tied to one thinking mode: a request can use adaptive thinking or extended thinking and get titles in either case. Claude Opus 5.6 (`claude-opus-5-6`) with adaptive thinking is one valid combination.